A paraplanner opens a brief for a new client and finds the estate section empty. She needs to know whether the software couldn't be reached, the data is still on its way, or the client simply has no records there.

Anthropic's estate-and-tax-brief skill, in the Claude for Financial Advisors plugin, keeps those cases distinct. A `NOTHING FOUND` return means the system was reached, searched, and holds nothing for the household. It is not a mismatch and is never re-dispatched. That part of the brief reads:

"Nothing found in [system] for [household] — searched [what the read reports it searched]"

Three other wordings are ruled out because each would mislead her. The placeholder sentence says the system couldn't be reached. A "— pending" marker says the data is still to come. A candidate question says someone else was found.